Whenever a price-lookup call times out, a purchasing analyst's automated assistant gives up and reports failure. She wonders whether an agent can be built to carry on past a broken tool.

Outtake, an AI cybersecurity company, reported exactly that with its Recon Agent, built on Claude. Jack Hayford, engineering lead for Outtake's agent platform, called handing an agent powerful open-ended tools such as a filesystem and bash "a huge step change." In Anthropic's July 22, 2026 article he said the team had observed plenty of cases where a tool was failing, for example from a network hiccup, and the agent "would just find the right workaround and continue."

Hayford gave two reasons it still reached a successful outcome. The rest of the harness (the surrounding memory, tools, skills and guardrails) was strong enough, and it left the agent room to improvise with those open-ended tools.